Up to 90% lower cost and up to 85% lower latency on long prompts were the savings Anthropic claimed when it launched a way for customers to supply Claude with additional background knowledge and example outputs. The savings came from caching frequently used context between API calls, and the feature Anthropic was announcing was prompt caching.